Two colleagues disagree about the prompt of a Claude agent that writes unit tests. One says deleting rules is pointless because the agent skips them anyway. The other says some rules are clearly followed, so removing those must cut the bill.

A measured prompt-cleanup experiment speaks to both positions. It included an engagement census, a count of how often each instruction was actually followed across runs. A forced-reasoning ritual was fully ignored, while a plan-file instruction was genuinely obeyed in 17 of 20 runs. Deleting all of it saved nothing, because turn count and context growth bound the per-run cost. The result is sharper than "models ignore dead text": even obeyed scaffolding was not where the cost lived. To settle their own case, the colleagues should measure the cleaned prompt on their eval against a cost bar named beforehand.